**How do I make a Linux host stop Claude Desktop sessions after an hour with no connection?**

*Exact commands, please.*

Run these as root in a terminal on the Linux SSH host to set a 60-minute limit:

```bash
install -d -m 0755 -o root -g root /etc/claude-desktop-ssh &&
rm -f /etc/claude-desktop-ssh/settings.json.new &&
printf '%s\n' '{"unattendedLimitMinutes": 60}' > /etc/claude-desktop-ssh/settings.json.new &&
chown root:root /etc/claude-desktop-ssh/settings.json.new &&
chmod 0644 /etc/claude-desktop-ssh/settings.json.new &&
mv -fT /etc/claude-desktop-ssh/settings.json.new /etc/claude-desktop-ssh/settings.json
```

If you adapt them, keep the `rm -f` line and the `-T` option. If another account owns `/etc/claude-desktop-ssh` or has been able to write to it, replace the whole folder instead of running these commands.

Each connecting device needs Claude Desktop 6.6395.0 or later. Warn users first: a remote server already disconnected for longer than the new limit stops within two minutes, and its running turns are lost.